"If someone asks a follow-up question, what connects it to the earlier conversation, and what deals with a reply that runs too long?" A backend engineer asks this while reviewing the CopilotKit finance assistant quickstart in `anthropics/claude-quickstarts` before a team demo.

Both jobs belong to `@ag-ui/claude-managed-agents`, the upstream npm package that translates between Claude Managed Agents and AG-UI. The package keeps one AG-UI thread per managed session, a managed session being the server-side conversation with an agent that Anthropic runs. Because each chat thread maps to one session, the agent remembers what was said earlier. Token streaming, tool activity, interrupts and turn time caps also live in the package.

Two limits matter for the demo: the quickstart's server caps each turn at 5 minutes, and it keeps the thread-to-session map in memory, so every restart begins fresh sessions.